Halfway through planning a spring menu, a caterer decides he wants a different model behind Claude Duet. He uses it in two ways, chatting back and forth and starting tasks, and he wonders where to make the change and whether he has to make it twice.

The place to go is Settings, where Claude Duet has a choice of model and a choice of effort level. One selection covers both kinds of use: according to the Claude changelog entry of December 21, 2026, the choice "applies to chat and tasks you start." So the caterer opens Settings, picks a model and an effort level, and those apply to his conversations and to the tasks he starts himself. The option is offered on Pro, Max, and Ultra plans, and on Team plans when the organization's settings allow it.